Coupler.io, a plugin in the Claude marketplace on claude.com, lists "Access data via natural language" as its first key feature. According to that listing, users can analyze data without SQL or coding skills. They connect to hundreds of data flows and dashboards and then get answers by asking questions in plain language, the way they would ask a colleague.